A machine learning researcher, Noah, runs Claude Code inside an evaluation harness, a program that scores it on test tasks. He doesn't want it fetching web pages or executing commands during those tests.

The `--restricted` flag, which requires Claude Code v2.1.248 or later, starts a restricted mode built for evaluation harnesses. It removes WebFetch and the built-in tools that run commands or code:

```bash
claude --restricted -p "query"
```

If one test needs a removed tool, Noah can keep it by naming that tool individually in the `--tools` flag.

The mode doesn't block every route to execution. Hooks, plugins, and MCP (Model Context Protocol) servers that he passes with flags can still run commands, so he should review anything his harness adds on the command line.